`repoURL`, `path` and `targetRevision` make up the `source` block for a Claude Enterprise MCP tunnel on Argo CD 3.1 or later. `targetRevision` takes the digest of the chart you verified; given a version instead, Argo CD deploys whichever chart the registry serves. Your chart values go under `helm.valuesObject` in this same block.

```yaml
source:
  repoURL: oci://us-docker.pkg.dev/anthropic-public-registry/charts/tunnel
  path: .
  targetRevision: <chart-digest>
```